**Parallel tool calls on the Claude API**

Parallel tool calls are several `tool_use` blocks returned in a single response. `claude-opus-5-6` might produce them when it has multiple independent calls to make. Each block carries a tool name, a unique `id`, and an `input`. An agentic loop, meaning the code that runs requested tools and sends back results, has to iterate over every `tool_use` block in `response.content` and cannot stop at the first. In this Anthropic Python SDK fragment, `run_tool` is your function that executes a tool by name.

```python
for block in response.content:
    if block.type == "tool_use":
        result = run_tool(block.name, block.input)
```